**Switching my budgeted agent from `high` to `xhigh` effort. `max_tokens` is 16k. Anything to change?**

Yes, raise `max_tokens` to at least 64k. That guidance applies at both `xhigh` and `max` effort, so that Claude has room to think and act on each request.

A large task budget doesn't provide that room. `task_budget` (a Messages API beta using the `task-budgets-2026-03-13` header, on supported models such as Claude Opus 5.6) is an advisory total for the entire agentic loop. `max_tokens` is the hard cap on tokens generated in each individual request, and reaching it truncates the response with `stop_reason: "max_tokens"`. The two are independent, so you can increase `max_tokens` without touching the budget.